The `<examples>` tag in Anthropic's ticket routing prompt introduces the numbered few-shot examples, which start at example 2 and run to example 9. An unnumbered worked example precedes them and shows Claude the output format. Each numbered one pairs an input `<request>` with an output `<summary>` and `<intent>`, in this shape (text elided):

```text
<example 2>
Example 2 Input:
<request>...</request>

Example 2 Output:
<summary>...</summary>
<intent>...</intent>
</example 2>
```

Including such examples improves accuracy and consistency.